`webhook-server.md` is an example file in the rest-api skill of the Zoom plugin, a Claude plugin kept in the partner-built folder of the anthropics/knowledge-work-plugins repository. It contains a complete production Express.js server for receiving Zoom webhooks. The server takes its secret token from the `ZOOM_WEBHOOK_SECRET` environment variable, uses the `PORT` variable or falls back to 3000, parses request bodies as JSON, and logs the timestamp, method and path of every request.

```javascript
const WEBHOOK_SECRET_TOKEN = process.env.ZOOM_WEBHOOK_SECRET;
const PORT = process.env.PORT || 3000;

// Middleware
app.use(express.json());

// Request logging
app.use((req, res, next) => {
  console.log(`${new Date().toISOString()} - ${req.method} ${req.path}`);
  next();
});
```